**Continuing a refused partial response on a model that disallows prefill**

Prefill means ending `messages` with an `assistant` message that the response continues, and some models reject it. Claude's beta Messages API makes an exception after a refusal. A retry on the fallback model may keep the same body and append one `assistant` message holding the refusal's partial text (trailing whitespace removed from the last text block) and paired server-tool blocks. The alternative is resending the body itself, meaning `system`, `messages`, `tools`, and other render-shaping fields. Both are ways to redeem the refusal's `fallback_credit_token`, which authorizes the prefill continuation.